Consider a Claude reply that reads `<summary>User leaves a positive review of their experience.</summary>` followed by `<intent>Support, Feedback, Complaint</intent>`. Anthropic's Python ticket router turns that text, held in `summary_and_intent`, into two separate values, using two lines for each. Should either tag be absent, its value becomes `""` and no error is raised. The tool for the job is `re.search` from Python's regular expressions library, with the `re.DOTALL` flag:

```python
summary_match = re.search(
    r"<summary>(.*?)</summary>", summary_and_intent, re.DOTALL
)
summary = summary_match.group(1).strip() if summary_match else ""

intent_match = re.search(r"<intent>(.*?)</intent>", summary_and_intent, re.DOTALL)
intent = intent_match.group(1).strip() if intent_match else ""
```